The hardware under a veterinary chain's appointment tools is being retired next month. Its developer planned to shut the old machine down on a Sunday, rebuild everything on the new one, and accept that clinic staff couldn't ask Claude about schedules in between.

In Claude Enterprise, the MCP tunnel that reaches those MCP (Model Context Protocol) tools can be served from more than one cluster or host, each with its own install of the tunnel stack. Moving the tunnel is one of the two reasons to do this: add an install on the new machine, and then remove the old one. The other reason is continuity. If the chain wants the tunnel to keep serving when one cluster or host stops, it can keep two installs running rather than removing either. Both installs need the same routes while they coexist.